**One of our Bedrock customers ignored their review cases, we missed Anthropic's attempts to contact us, and now that customer is cut off from some Claude models. Related? Who fixes it?**

The two could be related. With Enterprise Frontier Safeguards (EFS) on Amazon Bedrock, Safety Cases are files of flagged transcripts that the bucket holder is expected to answer within 7 calendar days. When an end customer's Cases go unanswered and Anthropic can't reach you, the platform, that end customer might lose access to the models that EFS covers.

The route back is your Anthropic account team: contact them to ask for the access to be restored. Going forward, S3 event notifications on `review-cases/` and `review-notices/` make new Cases harder to miss.